**I have a handful of personal and service account keys in the Claude Console. How do I pick one that's suitable for looking up our allowed IP ranges?**

Check two properties of each key. For reading the list through the IP allowlist Admin API (beta), choose a personal key or service account key that isn't scoped to a workspace, and make sure the account linked to it has the admin role. A key that you created for one workspace's project is the wrong pick, and so is a key tied to a non-admin account.

There is also a prerequisite: the allowlist belongs to an organization. If what you have in the Claude Console is an individual account, set up an organization before using this API. These keys cover reading; replacing the list takes an access token.